**Q: My Claude Code model picker says "Requires usage credits" next to Fable. I'm on a paid plan, so why would I need credits?**

A paid plan doesn't always cover Fable out of its included limits. Depending on your plan and your seat tier, Claude Code can bill Fable usage to usage credits, and in that case it isn't drawn from what the plan includes. The "Requires usage credits" label on the Fable row of the `/model` picker tells you that this billing applies to you. Check the picker by running `/model` with no argument before you select a Fable model, and you'll know ahead of time whether the work will be charged to usage credits.